A theatre's stage manager needs to let a new lighting designer view the cue sheet, later let him edit it, and remove his access when the run ends. In the Google Drive API v3, each grant of access is a permission, and the google-drive-api skill in Anthropic's claude-tag-plugins repository describes how to manage one.

`POST /files/{fileId}/permissions` creates it with a body of `{type, role, emailAddress | domain}`:

```json
{"type": "user", "role": "reader", "emailAddress": "user@example.com"}
```

That call accepts the params `sendNotificationEmail`, `emailMessage`, `transferOwnership`, `moveToNewOwnersRoot` and `supportsAllDrives`.

Afterwards, the permission lives at `/files/{fileId}/permissions/{permissionId}`. `GET` reads it, `PATCH` with a `{role}` body such as `{"role": "writer"}` changes the role, and `DELETE` revokes it. If the run is extended and the permission carries an expiry, the `removeExpiration` param clears that expiry.